**`aws_iam_role_policy.review`: access by prefix**

`aws_iam_role_policy.review` defines the review role's policy in the Amazon S3 Terraform setup file for Enterprise Frontier Safeguards (EFS). Its working permissions differ for each prefix:

- `review-cases/*`: write, read and list.
- `review-responses/*`: read and list only.
- `review-summaries/*` and `review-notices/*`: create new objects only, with no `s3:GetObject`.

Every one of these statements carries a `StringNotEquals` condition on `aws:SourceIdentity`, so a session using `anthropic-efs-review-removal` gets none of this access.